**Quote repository and feature request tracker**

The quote repository and the feature request tracker are two parts that a feedback analysis workbook created by the Claude app can include. The quote repository is a tab holding the most representative, compelling user quotes for each theme, and it is meant for persuasion, such as pitching a roadmap item to leadership or writing a PRD (product requirements document). The feature request tracker helps group related asks, estimate their impact and build a case for why something does or does not deserve prioritization.